**Finding a prompt's size in tokens before sending it to Claude**

To learn how many input tokens a conversation and system prompt will take up on `claude-opus-5-6`, ask the Claude API for a count ahead of the real request. The number arrives as `input_tokens` on the response object. In Python, the SDK method that returns it is `count_tokens`, found under `client.messages`:

```python
import anthropic

client = anthropic.Anthropic()
system = "You summarize documents."
messages = [{"role": "user", "content": "Summarize the key points"}]

count_response = client.messages.count_tokens(
    model="claude-opus-5-6", messages=messages, system=system
)
tokens = count_response.input_tokens
```